# How to test a Python client against temporary project tags failures

Three temporary failures from the Claude Admin API for project tags (beta, header `ce-project-tags-2026-10-09`) call for sending the request again. Putting the decision in a plain Python function lets you test all three without a network.

```python
def seconds_until_resend(status, headers, just_created):
    """Return a delay in seconds, or None for no retry."""
    if status == 429:
        return int(headers["retry-after"])
    if status == 503:
        return 1  # our own choice of pause
    if status == 404 and just_created:
        return 1  # our own choice of pause
    return None

assert seconds_until_resend(429, {"retry-after": "20"}, False) == 20
assert seconds_until_resend(503, {}, False) is not None
assert seconds_until_resend(404, {}, True) is not None
assert seconds_until_resend(404, {}, False) is None
```

**Step 1: cover `429`.** The `retry-after` header gives a number of seconds. The first assertion confirms that the client waits that long before resending.

**Step 2: cover `503`.** The request should be sent again, and that includes `POST` requests. A `POST` that ended in `503` might have made its change already, and repeating it leaves the same result. Write one test where your fake server applied the change before failing and one where it didn't, and expect an identical final state after the repeat.

**Step 3: cover both kinds of `404`.** A request for a project that was created moments earlier can return `404` for a short time. The SDK doesn't retry that error, so the function must. The last assertion matters just as much, because no other `404` for a project should be retried. The calling code supplies `just_created` from its own record of when the project was made.